**How a subagent's claim earns "confirmed"**

A finding is meant to be confirmed only after a separate agent has tried to disprove it and failed. Anthropic's orchestration mode example for the Claude API (Python, `claude-opus-5-6`) instructs each verifier subagent to rebuild the claims on its own with bash, hunt for contradicting evidence, and choose refuted when unsure. The verdict is a `report_findings` call whose summary reads `confirmed: <why>` or `refuted: <why>` and cites the deciding file:line or command output. Those bash commands execute unsandboxed on your machine. `verify_prompt_for` writes these instructions once per result:

```python
verify_prompts = [
    verify_prompt_for(task, result) for task, result in zip(subtasks, results)
]
```